To stop a solar-panel sizing tool from committing to a number too early, its developer added a home-made trick: call Claude once for rough notes, then call it again for the final recommendation. The Messages API has a built-in feature for this need, called thinking.

The underlying limit is that Claude writes one token at a time, a token being a word or part of one. Without thinking, the first words are already the answer, and Claude has no room to test an idea or catch a mistake first. Thinking provides that room, much like scratch paper, and keeps the work apart from the answer.

Tasks with several steps gain the most, such as debugging, analysis and agent work. Sizing a system from roof area, usage and budget is multi-step analysis. The developer sets `thinking` to `{"type": "adaptive"}` and reads the answer from the text block.